**Getting local work into a cloud session in a HIPAA organization**

To run a Claude Code cloud session on a branch under the unified HIPAA configuration (Claude Enterprise), the code has to come from GitHub. A developer who hasn't yet connected GitHub does that first, and connecting depends on an Owner having turned GitHub on. Next, the Claude GitHub App gets installed on the repository and the branch is pushed. This route is necessary because local repository upload stays off even with cloud sessions enabled, which is why `claude --cloud` refuses the upload.